A caterer reviews a list of corporate prospects, likes it, and says "looks good." He then wonders whether he has just agreed to have emails sent and contacts added to his CRM as well.

He has not. The grow-pipeline skill in Anthropic's small-business plugin, which runs prospecting from market research through to CRM logging, tells Claude not to treat one approval as approval for the whole chain. In its words, "The list, the copy, the send, and the CRM write are four separate decisions."

His yes covers the prospect list only. He next reads and edits the outreach copy. Sending then needs an explicit yes for that specific batch, and writing to the CRM needs its own yes. Approval for the first message also does not cover the follow-ups, which are confirmed separately or left as drafts.